Is it safe to take every minor upgrade of the Anthropic Terraform provider without checking it? Not necessarily. A release that raises only the minor number can include a change that is backward-incompatible, and the provider's beta status means resource types and arguments may shift too. Committing your lock file lets you pick the moment to upgrade. Apart from such exceptions, the provider's releases generally keep to the Semantic Versioning 2.0.0 conventions.